**My plan for a big Compliance API export: fan the work out across four keys and several endpoints so each gets its own 600 requests a minute. Sound right?**

That plan gives you no extra throughput. Anthropic's Compliance API allows 600 requests per minute for each parent organization, and that one allowance is shared by every key, every linked organization, and every `/v1/compliance/*` endpoint. Four keys running in parallel split the same 600 requests; they do not add up to 2,400.

Budget all of your workers against that single figure. On the Activity Feed, a `limit` of up to 5,000 per page lets each request carry more. The remote session endpoints also carry a second request budget on top of the shared limit, so count that in if the export touches them.